When an organization's ID changes, Claude Desktop may make copies of your Cowork tasks. If you had asked Claude to get back to you later in one of them, that follow-up stays on hold in the copy until you've sent a message there. In a deployment with the organization's own model provider, sending one message in the copied task ends the wait for that pending reminder.